A high school teacher reading about AI in classrooms is puzzled that an education company did not simply pick an ordinary chatbot-style tool and feed it student records. John Kennedy answers this in Anthropic's case study on Panorama, the company that chose Claude for its K-12 tools. Kennedy, formerly founder and CEO of Mesa (acquired by Panorama in 2023), explains why security was critical to the choice: "Standard AI tools that improve by learning from user interactions simply cannot be used with sensitive student data due to privacy concerns." His objection is to tools that get better by learning from what users put into them. Panorama implemented Claude in Amazon Bedrock through Amazon Web Services to work with student data under strict privacy standards.